A human is called in only when the Claude Code agent needs context that it cannot find by itself; otherwise the agent carries a task from pickup to implementation. Along the way it explores whatever context it can access, commits context files to the repository, and tests its assumptions through what platform engineering manager Evan Magnussen calls "antagonistic research." This workflow is Garner Health's standardized software development lifecycle, described in Anthropic's August 2026 article "Running auto mode in production."